A user who wants Claude to consult IP-office examination guidance, specifically the MPEP, the EPO Guidelines or UKIPO material, can get it through a connector in the Claude marketplace. Those examination guidelines and manuals are part of the patent and IP-legal coverage of the DeepIP connector, which gives Claude search and retrieval over them.